**We run staging and production in separate Claude Console Workspaces. Can a staging script read the output of a production batch?**

Not from staging. The Message Batches API scopes each Message Batch, an asynchronously processed group of Messages requests, to a Workspace in the Claude Console. A request can view all the batches created within the Workspace that it runs in, together with their results. Your staging script therefore sees every staging batch, and production batches are visible to requests that run in the production Workspace. To read the production output, run the request in the Workspace where that batch was created.